A steady run of Claude API requests can keep hitting the prompt cache long after the entry was first written, since each read refreshes it. For an estimate of hit rate, then, the entry's original age is the wrong thing to measure. What counts is the time since the request just before. Sorting logged timestamps and scoring a hit each time that gap is <= the time to live (TTL), with a gap equal to the TTL also a hit, is the TTL walk.